Three kinds of value are meaningful for `--max-concurrent-calls`, the `ant` CLI worker flag that limits simultaneous tool calls within a session of self-hosted Claude Managed Agents (beta). The default, `1`, runs calls one at a time. A higher number runs them concurrently under the same rules as in the SDK. `-1` turns the limit off. `ant beta:worker poll` ignores the flag when it has an `--on-work` script, so in that setup pass it to `ant beta:worker run`.

```bash
ant beta:worker poll --max-concurrent-calls 4
```